**`searchWithGmailQuery` in the archive-old-newsletters handler**

`context.emailAPI.searchWithGmailQuery(query)` finds the emails that the `archive_old_newsletters` action handler will archive in the email-agent demo from `claude-agent-sdk-demos`. The TypeScript handler subtracts `daysOld` days from the current date, keeps the date part of the ISO string, swaps hyphens for slashes, and places the outcome after `before:` in a Gmail query that matches three sender addresses.

```typescript
const cutoffDate = new Date();
cutoffDate.setDate(cutoffDate.getDate() - daysOld);
const dateStr = cutoffDate.toISOString().split('T')[0].replace(/-/g, '/');

const query = `(from:newsletter@techcrunch.com OR from:crew@morningbrew.com OR from:noreply@hackernewsletter.com) before:${dateStr}`;

const emails = await context.emailAPI.searchWithGmailQuery(query);
```